**400 error with `budget_tokens` on Claude Haiku 5.5**

*I send `thinking: {"type": "enabled", "budget_tokens": 8000}`. It works on Claude Haiku 4.5 and fails on 5.5. What's the fix?*

Claude Haiku 5.5 answers any `thinking` value of the form `{"type": "enabled", "budget_tokens": N}` with a 400 error, although Claude Haiku 4.5 accepts it. Switch to adaptive thinking, where you set no token budget and `output_config.effort` determines how much the model thinks. A Messages API request body for the new model looks like this:

```json
{
  "model": "claude-haiku-5-5",
  "max_tokens": 16000,
  "thinking": { "type": "adaptive" },
  "output_config": { "effort": "medium" },
  "messages": [{ "role": "user", "content": "..." }]
}
```

Compared with the Claude Haiku 4.5 request, the model ID and the `thinking` value change, and `output_config` is added.